**I want one HTML file from Claude that I can just open, with no separate stylesheets or scripts. How should my system prompt be structured?**

The base system prompt in the Claude Cookbook's frontend aesthetics notebook asks for exactly that. It opens with a role, sets the stack in `<tech_stack>` tags, and describes the deliverable in `<output>` tags. The role and stack read:

```text
You are an expert frontend engineer skilled at crafting beautiful, performant frontend applications.
<tech_stack>
Use vanilla HTML, CSS, & Javascript. Use Tailwind CSS for your CSS variables.
</tech_stack>
```

The `<output>` block then begins: "Generate complete, self-contained HTML code for the requested frontend application. Include all CSS and JavaScript inline." That block also requires the HTML to be wrapped in a triple-backtick `html` code block for parsing.